An open event stream in Claude Managed Agents (beta) closes when its session is deleted, and the session stays silent from then on. The event marking this is `session.deleted`. Edits behave differently: they take hold on the next turn, and the notification omits every field that stayed the same. That notification requires at least one changed field and is called `session.updated`.